A procurement assistant's backend marks customers as eligible for zero data retention (ZDR) by updating their user profiles with `POST /v1/user_profiles/{id}` under the `platform-efs-attestation-2026-11-05` beta. Its error handler retries every failure the same way, and the logs show a mix of `403` and `503` responses.

The two statuses call for different handling. A `503` means that Anthropic was unable to check the organization's access, and trying again is the right response.

A `403` points to something the developer must inspect. One cause is a credential without the needed role, which is developer or higher. The other is that the organization can't mark end customers. In that case, confirm that the Platform Zero Data Retention terms were accepted and that the credential belongs to the organization serving the end customers. Access can take a few minutes, and a continuing error is a question for the account team.